An operations manager at a travel agency lifts an update freeze on Claude Desktop, then hears from an agent who restarted the app once and still has updates blocked. The agency manages the app from the Enterprise Admin Console, where the **Block auto-updates** switch had been on.

From Claude Desktop 7.37095.0, a device remembers that switch as part of what it keeps from the last configuration download. Updates stay blocked at each launch until the app, at a launch, downloads a configuration with the switch turned off. The block ends at that launch or at the next one, so a single restart may not be enough.

The agent can launch the app again once it has downloaded the new configuration. Signing out also ends the block.